Requests that are in flight when Claude Code's self-hosted Agent Proxy begins to stop get up to 15 seconds to complete, and the process is gone within roughly 25 seconds. One condition extends the wait: if a request hook is installed and the hook's timeout plus 5 seconds is the longer period, the proxy waits up to that period instead. A hook timeout of 20 seconds, for example, gives a wait of up to 25 seconds. The signals that start this shutdown are `SIGTERM`, `SIGINT`, and `SIGHUP`.